An agent for a genealogy service cross-checks census records with search tools to build a family timeline. It runs on Claude Sonnet 5 at `max` effort. On long cases, the response holds pages of reasoning, then a timeline that breaks off after two entries, with this value:

```text
stop_reason: "max_tokens"
```

The pattern means adaptive thinking, which is on by default for Claude Sonnet 5, used most of a tight output budget. On long tasks it can take a large share, and `max_tokens` limits thinking and response text together.

Either of two changes resolves it: raise `max_tokens`, or drop the effort parameter to `medium`. If the service stays at `high`, `xhigh` or `max` effort, the limit should leave headroom for both thinking and tool calls, since this agent depends on each before it writes the final timeline.